**Q: I remember SSH support in the Claude desktop app being something limited or early. Has it actually shipped?**

Yes. Anthropic's claude.com changelog announced that SSH sessions in the Code tab of Claude Desktop are now generally available. The entry is titled "SSH sessions in Claude Desktop are now generally available" and is filed under the Desktop surface. The feature lets you run Claude Code on a remote machine you manage, starting from the Code tab of the Claude Desktop app. Anthropic's announcement lists it as available on the Pro, Max, Ultra, Team, and Enterprise plans.